**Deleting a Claude Enterprise group by API: which call, which permission, and what comes back?**

Send `DELETE /v1/organizations/rbac_groups/{rbac_group_id}` to the Admin API using an Enterprise Admin API key that has the `write:rbac_groups` scope. The Python SDK equivalent is:

```python
client = anthropic.Anthropic()

deleted_group = client.beta.organization.rbac_groups.delete(
    "rbac_group_01UvWxYzAbCdEfGhIjKlMn"
)
```

A successful response holds the group's `id` and a `type` that confirms the deletion:

```json
{
  "id": "rbac_group_01UvWxYzAbCdEfGhIjKlMn",
  "type": "rbac_group_deleted"
}
```

Deletion applies to groups with `source_type: "direct"`, which your enterprise created itself. Trying it on a `scim` group, one provisioned by your identity provider, returns 400. Claude Console organizations don't have the group endpoints.